**Noticing a soon-to-expire environment key in the server log**

When an environment key for self-hosted Claude Managed Agents nears the end of its life, the server reports it repeatedly. Once 30 days or fewer remain, every request made with that key produces a logged warning. An environment key is what the dispatcher and other polling processes use with the server. To find these entries in the server's log on a Kubernetes deployment, search for lines whose warning begins with this text:

```text
environment key is within 30 days of expiry
```